**Filtering for `"failed"` and `"needs-auth"` in the Claude Agent SDK**

`"failed"` and `"needs-auth"` are the two statuses that identify MCP (Model Context Protocol) servers that won't be usable in an Agent SDK query. Filter the init system message for them. Servers still `"pending"` need a later check.

TypeScript:

```typescript
if (message.type === "system" && message.subtype === "init") {
  const unavailableServers = message.mcp_servers.filter(
    (s) => s.status === "failed" || s.status === "needs-auth"
  );
}
```

Python:

```python
if isinstance(message, SystemMessage) and message.subtype == "init":
    unavailable_servers = [
        s
        for s in message.data.get("mcp_servers", [])
        if s.get("status") in ("failed", "needs-auth")
    ]
```